At a university, Dev supports a research channel that also exists under another department's Slack workspace. He suspects that its model setting comes from over there and needs enough detail to find the place in Slack.

The Anthropic Terraform provider (public beta) exposes this in its `anthropic_beta_claude_tag_slack_channels` data source, whose `sources` object gives the settings level behind each Claude Tag setting. Under `items.sources.model` and `items.sources.reply_mode`, the `slack_grid_channel` level holds a read-only `slack` object with Slack's own identifiers for the channel under that other workspace. `channel_id` starts with `C` or `G`, such as `C0456EFGH`. `workspace_id` identifies the workspace the channel is in and starts with `T`, such as `T0123ABCD`.

```
items.sources.model.slack_grid_channel.slack.channel_id
items.sources.model.slack_grid_channel.slack.workspace_id
```

Dev reads these with `include_inherited = true`. They sit one layer deeper than the `slch_` identifiers that the `slack_channel` and `slack_parent_channel` levels carry directly.